**Worktrees in Claude Code**

Worktrees give each Claude Code session a separate git checkout, so sessions running in parallel each edit their own copy of the files. They support parallel work without being a way to run agents. Use them for sessions you run yourself. A session dispatched from agent view (the research-preview screen opened with `claude agents`) moves into a worktree of its own before it edits files, and each subagent you spawn can get one too.